The Analytics API cost report, `GET /v1/organizations/analytics/cost`, is the beta endpoint that Claude Enterprise organizations use to pull spend by project tag. Its amounts are in cents, can include fractions of a cent, and already include the organization's discount, though they may not match the invoice. Each call returns up to 1000 rows. While `has_more` is true, the caller must keep paging, or totals will come up short.